Who is on the other side of a product built on the Claude API? It might be an app user asking a support chatbot for help, or a developer calling Claude through a reseller's gateway. In both cases the person is a customer of the organization and reaches Claude through that organization's product or platform. Anthropic's user profiles feature, which separates such traffic customer by customer, calls these people end customers.